**Two edge cases for deck-refresh: a slide headline no longer matches the new numbers, and my mapping uses different units than the deck. What happens?**

In the first case Claude flags the slide and does not rewrite it. The deck-refresh skill in Anthropic's financial-services repository says not to rebuild slides, so if a slide says "margins compressed" but margins went up, Claude points out the mismatch and leaves the wording. In the second case, where the difference is unit style, the deck wins. If the deck uses `$MM` and your mapping says `$M`, Claude matches the deck's notation when it inserts the new figure. The skill sums this up as "Values change; style stays."